Professional software engineers and builders of advanced agents got a new option in late 2025 that cost less than previous Opus models. It also suited complex specialized tasks, and Anthropic reported step-change gains in computer use, vision, and coding. On its release date, November 24, 2025, it ranked as Anthropic's most intelligent model. That model was Claude Opus 4.5.